**My wallet holds some tokens that trade for a fraction of a cent. I figured the TRES balance check against DeBank would at least list them in the report, even if it doesn't compare them. Is that how it works?**

It isn't. The `tres-asset-balance-validation` skill in the TRES Finance plugin for Claude Code applies a fiat-value filter to the data it fetches from DeBank, and any token with `price < 0.01` is discarded. Those tokens are excluded from all matching, display and reporting, so they are neither compared with TRES balances nor shown in the discrepancy report. The condition tests the token's `price` field, so what matters is the price of the token and not the amount you hold.